**Design note: delivering helper and preview settings to Claude Desktop on 3P**

A fleet of mixed devices will run Claude Desktop on 3P, the desktop app in third-party mode. This note records four managed-configuration keys and how they reach devices.

| Key | Name in the app | Since | Purpose | When unset |
| - | - | - | - | - |
| `inferenceCredentialHelper` | Helper script | 1.2581.0 | Absolute path to an executable that prints the credential, optionally with headers for every model request | No default listed |
| `inferenceCredentialHelperWindows` | Helper script (Windows) | 2.2553.0 | Full path to the script that Windows devices run instead | Helper script runs on every platform |
| `inferenceCredentialHelperTtlSec` | Helper script TTL | 1.2581.0 | Seconds (1 or more) that the script's output is cached before the script runs again | 3600 |
| `userContentRendererUrl` | Artifact preview iframe origin | 1.24012.0 | HTTPS origin that serves artifact and file previews | www.claudeusercontent.com |

**Approval.** The first three keys are consent required, along with `inferenceCredentialHelperArgs`, `inferenceCredentialHelperTimeoutSec` and `inferenceCredentialHelperSilentRefreshEnabled`. If a bootstrap server (a server that returns configuration to the app) delivers one of them, the value takes effect only once the user approves it. The exception is a server whose address was set by machine-scoped device management, and `trustBootstrapDelivery` overrides the default. No approval applies to values set in an MDM profile, the local configuration file or the Enterprise Admin Console. `userContentRendererUrl` does not carry the consent-required label.

**Decisions.** The helper keys go in the MDM profile, so users are not asked to approve them. Windows gets its own script path. The TTL stays at 3600 seconds, one hour of caching. `userContentRendererUrl` stays unset, because the fleet has no preview server of its own.